Social Security numbers, credit card numbers, bank account numbers and passwords are the four kinds of data that the Zoom plugin's customer support co-browsing guide, published in anthropics/knowledge-work-plugins, says stay hidden from a support agent. Its list adds one general rule: any field given the `.pii-mask` class is hidden too, as with the example form's SSN input. The feature doing the hiding is Zoom Cobrowse privacy masking.

```html
<input name="ssn" class="pii-mask" placeholder="SSN">
```